While auditing his Claude Console organization, Hiro finds dozens of personal API keys that nobody remembers making. His company has used Claude Desktop on 3P with the Claude API and Claude Console sign-in for a long time.

Versions of Claude Desktop before 3.1623.0 created one such key whenever a user signed in with Claude Console, and the app never deletes them. Updating doesn't retire them either. A device that signed in the old way and moves to 3.1623.0 or later continues with its key until one of three things happens: Hiro revokes the key in Claude Console, the user signs out, or `enforceConsoleSignInOrgList` is set to `true`.

After that, the device's next sign-in creates no key. Hiro updates the devices and revokes the leftover keys in Claude Console.